`allow` is one of three `toolPolicy` values in a `managedMcpServers` entry, the configuration for organization-pushed MCP servers in Claude Desktop on 3P (third-party mode). It pre-approves the tool, except in Code, and Auto mode's safety check still applies. GitHub tools that cannot be undone, and Microsoft 365 tools that send or schedule, need an exact name set in MDM or the Admin Console to be pre-approved.

```json
"toolPolicy": { "read_*": "allow" }
```